Once Claude has read `operator-guide.md`, it can assist with three jobs on a self-hosted Claude Managed Agents server:

- configuring the server,
- running the server,
- writing code that connects to the server.

The file is the operator guide that each release's archive includes, and it covers that release's version. Have Claude read the copy from the release that you are working with.